`user_ids[]` is an optional array-of-strings query parameter on the Claude Compliance API's beta endpoint `GET /v1/compliance/organizations/{org_uuid}/user_preferences`. It restricts the list to the named users and accepts at most 10 entries per request. An entry that does not name a current member of the organization matches nothing. Omitting the parameter lists every eligible member. The IDs themselves can be enumerated with `GET /v1/compliance/organizations/{org_uuid}/users`.